**Onboarding note: your first `ant` sign-in on the remote dev box**

Welcome to the team. You'll call the Claude API with `ant`, Claude Platform's command-line tool, and you'll do it from a remote host that has no browser.

On a laptop, `ant auth login` opens a browser and runs an OAuth flow against the Claude Console. The remote host can't open one, so add `--no-browser`:

```bash
ant auth login --profile sandbox --no-browser
```

The CLI prints an authorize URL. Open it, complete the flow, and paste the code that you get back into the terminal.

**What `--profile sandbox` does.** A profile is the name under which the CLI stores a sign-in. If `sandbox` doesn't exist yet, this command creates it. It also becomes the active profile, the one used by every command that names no profile. Without the flag, the sign-in would go to whichever profile is already active, which is `default` until another is activated. Setting `ANTHROPIC_PROFILE` for the sign-in has the same activating effect as the flag.

**What you'll be asked.** On a profile's first sign-in you choose a workspace, and before that an organization if you belong to more than one in the Claude Console. The token covers that workspace only, so resources in other workspaces stay invisible to the CLI. Adding `--workspace-id wrkspc_01...` skips the workspace picker.

**What lands on disk.** Look in `$ANTHROPIC_CONFIG_DIR`, whose default location varies by operating system. You'll find `credentials/sandbox.json`, which each sign-in writes, and `configs/sandbox.json`, which the first one creates.

**Where this doesn't apply.** Interactive sign-in is for local development and scripting on your own machine. Our CI jobs, servers and containers are non-interactive, and Workload Identity Federation is the option for those.